**Worked example: summarizing a long chat at a moment the app chooses**

Consider a trip-planning assistant built on the Claude API. A user has spent forty messages settling on dates and cities, and has just started discussing hotels. The developer wants the earlier planning condensed now, at this change of topic.

On-demand compaction, which Anthropic announced in beta on September 14, 2026 for select models, fits this case. It lets the application choose when a conversation is summarized rather than waiting for the conversation to reach a limit.

**Making the summary.** The app submits the forty planning messages for compaction. Because an on-demand compaction request can run in the background, the developer runs it that way. The API returns a signed compaction block, meaning a summary of the messages that were sent.

**Building the next request.** The forty planning messages are no longer included. The app sends the compaction block first, in their place. The hotel discussion is recent and the developer wants its exact wording, so those turns are kept word for word after the summary, which on-demand compaction allows.

| Position | Without compaction | With on-demand compaction |
|---|---|---|
| First | Forty planning messages | Signed compaction block summarizing them |
| After that | Recent hotel turns | Recent hotel turns, word for word |

In this example the app picked the moment itself, ran the compaction request in the background, and on later requests led with the block while preserving the newest turns exactly as written.